Ibrahim, an IT lead, is happy for staff to use orchestrated multi-agent runs in Claude Code but wants to block the mode that opts them in to large ones. He lowered the maximum effort level and assumed that settled it.

The mode is ultracode, and an effort cap does not turn it off; the cap only lowers the effort level at which a session with ultracode on runs. No managed setting rules out ultracode by itself. Wherever it is available, users can enable it with `/effort ultracode`. What does make ultracode unavailable is turning off dynamic workflows, the scripts that orchestrate many subagents, for example with `"disableWorkflows": true` in managed settings. Ibrahim therefore chooses between keeping workflows with ultracode reachable, or disabling workflows and losing both.